A CVE or protocol vulnerability, a people or Code of Conduct matter, and coordination that calls for an immediate or focused response from a limited audience are the only grounds on which the Model Context Protocol (MCP) project moves a Discord conversation out of public view. Such cases use a private channel, open only to designated maintainers and Community Moderators. The default on the MCP Contributor Discord is public, though some maintainer decision channels are read-only.